"The OS identity broker is unavailable", when Claude Desktop on 3P shows it on Windows, points to the device's relationship with Microsoft Entra. The check to make is whether the computer is Entra joined or Entra registered; either state is acceptable. On Windows the OS identity broker is Web Account Manager (WAM), the built-in Microsoft sign-in component that ships with Windows 10 and later. Claude Desktop on 3P uses it for Entra ID sign-ins that are configured for the broker instead of a browser or device code.